At interim visits, a participant receives a directed examination that focuses on intervention-related findings, while every body system is examined at baseline and again at the final visit. That split between directed and complete physical examinations is the schedule that Anthropic's clinical-trial-protocol skill sets when Claude drafts the Physical Examinations part of Section 8.2, Safety and Other Assessments, in a clinical study protocol.